`client.Messages.New` in the Claude API Go SDK returns an `err` that is checked in two layers. An `errors.As` test separates API error responses from transport-level failures, and a `switch` on `StatusCode` then separates 404, 429 and all remaining statuses.

```go
_, err := client.Messages.New(ctx, params)
if err != nil {
    var apierr *anthropic.Error
    if errors.As(err, &apierr) {
        switch apierr.StatusCode {
        case 404:
            // bad model ID / resource
        case 429:
            // back off and retry
        default:
            // other API error
        }
    } else {
        // transport-level error
    }
}
```